**Q: `verification_enabled` is missing from a Claude Code Review config event in the Compliance API. Can I store it as false?**

Store it as "no preference set" instead. In the `claude_code_review_config_updated` activity returned by `GET /v1/compliance/activities`, `verification_enabled` says whether the verification stage of Claude Code Review is now enabled for the organization. The field is absent when the organization has not set a preference, and in that case the default applies. Absence is therefore a separate state from an explicit false.

The field is an optional boolean that may be null. Its counterpart `previous_verification_enabled` gives the value before the change, and is absent when no configuration existed or no preference was set.